Lovable is a software startup based in EMEA (Europe, the Middle East and Africa) and the subject of an Anthropic customer case study about the Claude Platform. Its product takes a plain-language description of an app and turns it into production-grade software. A user shapes the result through a back-and-forth conversation, refining the app until it matches what they had in mind.